While resolving a merge conflict, an engineer at a bus-timetable app accidentally dropped the whole `anthropic_workspace` block, including its `lifecycle { prevent_destroy = true }` line. The pipeline ran `terraform plan` on the result, and the plan failed. The workspace was untouched.

The `lifecycle` line could not have helped, since it left with the block. What held was `deletion_protection`, an argument of the Anthropic Terraform provider that defaults to `true`. The provider reads it from Terraform state, so it stays in force after the resource block is deleted. Whenever a deleted block or `terraform destroy` would destroy a protected resource, the plan fails and nothing is destroyed.

The engineer restores the block and plans again. Only resource types that have the argument get this protection; `anthropic_service_account`, `anthropic_federation_rule` and `anthropic_skill` are other examples, and each type's Terraform Registry page shows it.